**Transcript location for Claude Code worktree sessions**

A Claude Code session's transcript follows Claude into a git worktree, which is a separate working directory with its own files and branch. When Claude enters a worktree that Claude Code created with git, the session is recorded under its new working directory, just as it is with the `/cd` command. As a result, `/desktop` and `--resume` find the session there. When Claude exits that worktree, the transcript moves back by the same mechanism.